A production day can look finished and still be short of data. In the Claude for Manufacturing plugin, the morning-plant-pulse skill treats a day with fewer shifts of MES (manufacturing execution system) output than most days as a gap, and any gap heads the freshness banner. An export source flagged under `future_timestamps` has its dates distrusted. Spelling matches get similar caution: unless a rule is `approved`, in which case it is applied unchanged and not proposed again, it stays "proposed, awaiting approval" with provisional rows. These rules belong to the `freshness` and `normalizations` keys of `pulse_model.json`.